# Questions and Answers: Quality Tooling at Delight.ai

*What do Delight.ai's agents handle?*
Clara Park, a software engineer on Sendbird's AI/ML team, said Delight.ai deploys AI support agents for companies like Mixpanel and for on-demand services in retail and travel. They take on high-volume conversations about subscription changes and order support, along with edge cases that formerly went to a human.

*Where does Claude Code come in?*
The AI/ML team uses it to build the internal tooling that readies each deployment for production. Park said essentially the whole debugging and regression testing workflow was built on it, which lets the team test agents at scale and catch issues before customers meet them. She said the team couldn't really do that before. Delight.ai's case study reports that every customer deployment is regression-tested through Claude Code-built tooling.

*What does the regression testing tool need as input?*
It takes a user persona and a scenario. From those it generates conversations automatically and runs them at scale.

*Who approves a launch?*
Delight.ai validates the agent with the regression tool first. The customer's own QA team goes through it afterward and gives the go-ahead to ship.

*What does the conversation debugger show?*
For an agent with a production problem, it pulls the conversation log, surfaces the system prompt, and sets expected behavior next to actual behavior. Opus runs the analysis that locates where to fix the issue.

*How are the models themselves evaluated?*
An internal test set holds real examples of hallucinations, out-of-scope handling, and intent classification edge cases, and the best performer on a task gets that task. Criteria vary: summaries need speed, while hallucination detection can be slower but depends more on accuracy.